**I spend a lot of time chatting with Claude about my work, and then I switch over to Cowork to get a task going. Do I have to give it all the background again each time?**

No. With Claude's Memory feature, what Claude remembers in chat comes with you into Cowork in the cloud. According to the Claude changelog, the purpose is that you don't have to re-explain yourself when you move from a conversation to a task. This depends on memory being on. It is on by default for the Free, Pro, Max, and Ultra plans. On Team and Enterprise plans, admins control whether it is available, and it stays off for an individual user until that user turns it on.